Keeping an application wholly within the AWS security boundary does not mean giving up the Messages API shape of the Claude API. One offering preserves that shape while running on infrastructure that AWS manages. Anthropic personnel cannot access its inference infrastructure, a property known as zero operator access, which makes it suitable for building sensitive applications. The offering is Claude in Amazon Bedrock, reached through the `bedrock-mantle` endpoint.